"Okay, let's check the weather for San Francisco, CA:" is what `claude-opus-5` streams in an example Messages API request before it calls the `get_weather` tool. The sentence arrives piece by piece as `text_delta` events in a `text` block at index 0, which a `content_block_stop` event then ends. A stream parser should therefore allow for prose ahead of the call and should not assume that the call sits at index 0. Here the call comes second, at index 1, in a block of type `tool_use`.